**Q: How long before `/portfolio-status` calls a matter stale? And is there a different clock for reserves?**

Thirty days for a matter, sixty for a reserve. The litigation-legal skill in Anthropic's claude-for-legal repository has three date-based anomaly rules:

```
Overdue deadline: next_deadline < today and status != closed
Stale:            last_updated < today - 30d and status != closed
Stale reserve:    materiality == reserved and last_updated < today - 60d
```

An overdue deadline is flagged once `next_deadline` has passed on a matter that is not closed. A non-closed matter with no update in more than 30 days is stale. A matter whose materiality is `reserved` and that has gone more than 60 days without an update gets its own flag, because reserve recalibration is likely overdue.